**A pairing conversation about Claude Managed Agents tool configuration**

Priya and Tomás were reading this TypeScript together.

```ts
const agent = await client.beta.agents.create({
  name: "Refactoring Helper",
  model: "claude-opus-5-6",
  system: "You refactor code in small steps.",
  tools: [
    {
      type: "agent_toolset_20260401",
      default_config: { permission_policy: { type: "auto" } },
      configs: [
        { name: "web_fetch", enabled: false },
        { name: "web_search", enabled: false },
      ],
    },
  ],
});
```

**Tomás:** Nothing runs yet, correct?

**Priya:** Correct. That call stores the agent, a versioned definition we can reuse. Work happens in a session, which we start second with `client.beta.sessions.create()`, pointing at `agent.id`. Without an agent already created, a session has nothing to run.

**Tomás:** Why does the toolset have both `default_config` and `configs`?

**Priya:** `default_config` holds the toolset's default settings, here a permission policy of type `auto`. `configs` addresses tools one at a time by name. Our two entries turn off `web_fetch` and `web_search`.

**Tomás:** Suppose one task needs a different tool list. Do we build another agent?

**Priya:** No. We create that session with `agent: {type: "agent_with_overrides", id, version?, ...}`. It can replace `model`, `system`, `tools`, `mcp_servers` or `skills`, and the change reaches that session only.

**Tomás:** Our test suite is slow. Can the agent read my messages while a tool call is in progress?

**Priya:** It can if the session was created with `async_tools: {type: "enabled"}`. Then it keeps working and reading messages during tool calls. That setting belongs on the session create call, it is off when left out, and it cannot be enabled once the session exists.

**Tomás:** So we add one line?

**Priya:** One line, plus a look at our client. Enabling it changes how the client answers calls, so we study that before shipping.